**Matching the kind of move to a command**

The kind of change a legacy system needs decides which code-modernization plugin command comes next. A team staying on the same technology but moving to a newer version of it, or of the platform supporting it, is sent to `uplift`. One that rewrites the system piece by piece in a different technology goes to `transform`. A full rebuild on a new architecture points to `reimagine`. This routing is written into the recommendation produced by the modernize-assess command.